**Reviewing diffs and using worktrees on a repository in WSL 2**

Someone whose repository lives in a WSL 2 distribution on Windows can review changes as visual diffs, check branch and pull request status, use worktrees, open side chats and run several sessions in parallel. The git and toolchain doing the work behind those features are the ones within the distribution. Claude Code Desktop provides all of this in a WSL session, its Code tab session that executes inside the distribution.